**Which object decides where bash commands run in Claude Managed Agents: the agent, the session, or something else?**

The environment does, through its `config.type` field. It takes one of two values:

- `"cloud"` runs the container on Anthropic's infrastructure.
- `"self_hosted"` moves tool execution to your own infrastructure.

The setting concerns tools, meaning bash commands, file operations and code. The agent loop is a separate piece that runs on Anthropic's orchestration layer. The agent object holds `model`, `system`, `tools`, `mcp_servers` and `skills`, so it says which tools exist, while the environment's `config.type` says where they execute.